Early in the session, a trader wants to know whether a particular stock can be borrowed and which borrow requests she already has outstanding at Clear Street.

The securities lending part of the Clear Street Studio connector for Claude answers this. It lets users check three things: locate orders, available inventory and the easy-to-borrow list. The marketplace listing gives a prompt close to her question: "Is TSLA on the easy-to-borrow list, and what locates do I have open?" She can put in her own ticker and ask Claude the same way. The connector checks rather than acts; its listing says it is read-only and can't place orders, move cash or change her accounts. Access requires a Clear Street Studio login with AI connector access enabled, which her Clear Street representative can turn on.